**Is there a way to manage Bing ads from inside Claude, or do I have to use a separate dashboard?**

There is a plugin for this in the Claude marketplace called Microsoft Ads by Markifact. Its stated purpose is to let you create, manage and report on Microsoft Ads in Claude, and Microsoft Ads is the same platform that many advertisers still call Bing Ads. The plugin is made by Markifact, and the marketplace files it under two categories, Marketing and APIs. Its page in the marketplace has an "Add to Claude" link.